**I assumed the Claude Code Agent stack from the re:Invent 2025 demo runs everything under a single IAM role. Is that right?**

No, it uses two. The CDK stack in Anthropic's archived riv2025-long-horizon-coding-agent-demo repository creates an Execution Role and a separate Task Role. The Execution Role is the one that pulls images and writes logs. It carries `AmazonECSTaskExecutionRolePolicy` and the `secretsmanager:GetSecretValue` permission; Secrets Manager is where this stack stores the Anthropic API key. The Task Role holds the permissions of the container itself. If you adapt this code, the repository's README asks you to review the IAM policies against your own threat model before deploying to any account that holds real workloads or data.